Marta runs a landscaping company and spends most days on job sites. A dozen people have asked for quotes, and she would like the follow-up messages to go out while she is working. She wonders whether Claude can write them and hit send.

With the lead-triage skill in Anthropic's Small Business plugin (GitHub repository anthropics/knowledge-work-plugins), Claude writes them but does not send them. One of the skill's approval gates, the rules that limit what Claude does on its own, reads: "Never send an email." Claude drafts only, and the owner sends from their own inbox.

After ranking the leads, the skill has Claude ask, "Draft follow-ups for any of these?" On a yes, it writes one email per selected lead and shows the drafts. If Mail is unavailable, the drafts come in chat as subject plus body for Marta to paste. Either way, she does the sending.